**A colleague told me a Claude plugin's agents never run in chat, full stop. True? And what are they for anyway?**

Mostly true, with one exception. Agents in a Claude plugin are specialists that Claude can delegate part of a task to. They work in Cowork and Claude Code, and chat skips them unless the conversation uses the unified Claude experience, which combines chat and Cowork.

So if your chat conversation doesn't have the unified experience and you need a plugin's agent, run the task in Cowork or Claude Code. Keep in mind that agents can run commands on your computer when Claude Code runs there and in Cowork sessions on your computer.